**Q: My plan on Windows: do the Claude CLI login in a Linux shell, then launch my app from Windows as usual. Any catch?**

Yes, the second half of that plan needs to change. On Windows, you can install the `ant` CLI inside Windows Subsystem for Linux (WSL) with the curl command, then sign in there:

```bash
curl -fsSL https://platform.claude.com/install/ant.sh | sh
ant auth login
```

The sign-in stores an access token that the Claude SDKs locate by themselves. When you sign in inside WSL, run your code inside WSL as well so that it finds that sign-in. Keep the install, the login, and the app together in WSL.